A Claude Tag federated connection, which lets Claude reach an organization's system with a short-lived signed token, takes its scope from its bundle, the grouping that holds it. The connection applies wherever that bundle applies, within the limits for channels with guests and for Slack Connect channels. An admin should therefore know before setup whether Claude is to use it in particular channels, in particular workspaces, or in all of Slack.